Both saving an agent and opening a session with it fail with a `400` error on your self-hosted Claude Managed Agents server. Read the last words of the message. If they resemble `web_search is turned off`, the agent asks for a web tool that the server's `web_tools` settings have switched off. Either side can change: enable web tools on the server, or set `"enabled": false` in the agent's entry for the tool.